**With a pushed authorization request, Claude's server already has my state and nonce. Can I skip saving them, or reuse one set for every login?**

Neither. In Sign in with Claude (beta), generate a new `state`, `nonce` and code verifier on each click, and save them with the returned `request_uri` in the user's session. Steps 2 to 4 (checking the callback, exchanging the code and validating the ID token) use the stored `state`, `nonce` and verifier. In Python with authlib:

```python
import secrets
from authlib.oauth2.rfc7636 import create_s256_code_challenge

state = secrets.token_urlsafe(32)
nonce = secrets.token_urlsafe(32)
code_verifier = secrets.token_urlsafe(64)
code_challenge = create_s256_code_challenge(code_verifier)
```

The challenge goes in the request to `https://auth.claude.com/v1/oauth/par`. The verifier stays in the session until you send it with the code in Step 3.